Only five models take extended thinking: `claude-opus-4-6`, `claude-sonnet-4-6`, `claude-opus-4-5-20251101`, `claude-haiku-4-5-20251001` and `claude-mythos-preview`. On a Claude model without the feature, a Claude API request can't contain this fragment:

```json
{
  "thinking": {"type": "enabled", "budget_tokens": 2048}
}
```

The API's message tells the developer to control thinking through `thinking.type.adaptive` and `output_config.effort` instead. The rejection is a 400 `invalid_request_error`, recognizable by its first words, `"thinking.type.enabled" is not supported for this model.` Extended thinking, the fixed budget set by `budget_tokens`, is deprecated.